A stamp-collecting catalog sends scans to Claude through the Claude API, and its developer has been predicting usage from each file's size in kilobytes. The predictions keep missing.

Claude measures an image by its dimensions. It cuts the picture into patches of 28×28 pixels, and each patch is one visual token, the unit Claude processes and bills. The count is `⌈width / 28⌉ × ⌈height / 28⌉`, with each division rounded up, so a partial patch at an edge counts as a whole one.

```python
import math

def visual_tokens(width, height):
    return math.ceil(width / 28) * math.ceil(height / 28)

print(visual_tokens(200, 200))    # 64
print(visual_tokens(1000, 1000))  # 1296
```

This Python function works directly for scans within the model's resolution limits. A scan larger than those limits is downscaled before processing, so the formula then applies to the downsized dimensions.